**Automox MCP server: tools, resources and prompts**

The Automox MCP server for Claude, the official Model Context Protocol (MCP) server for Automox, exposes three kinds of components. It has 133 MCP tools spread across 18 domains, such as devices, policies and patches. It has 14 MCP resources, some of which are interactive MCP App UIs. It also has 6 workflow prompts. These counts come from the plugin's listing in the Claude marketplace.